An agent on the Claude API can make fewer calls and still show its first text later than before. One possible cause is tool results loaded into the opening user turn: the first call may then spend time thinking before any output appears, and the remaining calls carry more input tokens. These are the costs of prefetch. Evaluating it takes the typical wait, the slowest cases, and, where a person is watching, the time until something visible arrives.